After an afternoon browsing claude.com/marketplace, a freelance web designer named Hana wants everything she saw to show up in her terminal. She opens Claude Code and starts typing `/plugin marketplace add` with the site's address.

That command isn't meant for that site, because two different things have similar names. Claude Marketplace is the website at claude.com/marketplace, a place for browsing plugins, connectors, partner products, and service partners. It isn't a marketplace you add with `/plugin marketplace add`.

A Claude Code plugin marketplace is something else: a repository or directory with a `.claude-plugin/marketplace.json` file that names plugins and where each is fetched from. Those are what the command adds. Hana can keep using the website to look around, and install plugins in Claude Code through the **Discover** tab of `/plugin`, which lists the plugins from her marketplaces.